**Q: I'm writing a fresh MCP client with no legacy support at all. Must it call `server/discover` first to check the version?**

No probe is needed. Under SEP-2575, "Make MCP Stateless" (a Model Context Protocol proposal created 2025-06-18, status Final), probing with `server/discover` is recommended for STDIO clients that support both a new stateless version and a legacy version requiring the `initialize` handshake, because they have to determine which one to use. A client that supports only new-style stateless versions has no such choice to make. It uses its preferred protocol version directly and handles `Unsupported protocol version` errors normally. `server/discover` still serves as the RPC for capability discovery.